**Reaching a Zoom App's WebView from Chrome**

Besides right-clicking in the app panel for "Inspect Element", a developer has a second way to debug a Zoom App: locating its WebView from Chrome's `chrome://inspect` page. For that to work, Zoom is first launched with a remote debugging flag. The Debugging Guide in the Zoom plugin for Claude names this method remote debugging and notes that DevTools access varies with client version and settings, with some surfaces lacking support.